**A root `SKILL.md` and other causes of a full submodule fetch**

A `SKILL.md` at the root of a marketplace repository makes the whole repository one skill's directory, so Claude Code can't tell which git submodules hold plugin files and fetches every one. An unreadable file has the same effect: the marketplace file, one of the plugin's config files, or `.gitmodules`. These cases are exceptions to the selective fetch in Claude Code v2.1.295 or later, which otherwise takes only the submodules holding plugin files.